Months ago, Aiko wrote down the features that the support team's role could reach and hard-coded the list into an onboarding page. The role has a single broad grant covering stable features, and she assumed her list would stay accurate.

In the Claude API's List RBAC Role Permissions endpoint, a beta endpoint available to Claude Enterprise organizations only, that grant appears as the `action` value `capability_access_all_ga` on an `organization` resource. The wider mode, `capability_access_all`, grants every product-feature entitlement except `inference_hooks_inspection`. `capability_access_all_ga` grants the subset of those entitlements that are for stable features, as that subset stands at permission-check time. Neither mode grants model-access entitlements.

Because the subset is determined when the permission is checked, Aiko's fixed list reflects only the day she wrote it. She rewrites the page to say that the role covers stable product features and that this grant includes no model access.